AI Fluency for students, a Claude Academy course, recommends that learners have access to an AI chat tool so that they can do hands-on practice. The examples in the course use Claude.ai. That particular tool is not required, however, because any chatbot will work.